**Filtering what a script hands back to Claude**

Ben, a DevOps engineer, has a `notes.txt` with a deploy token in it. He deletes the line by hand before each session so that scripts Claude writes don't return the token to Claude.

A hook can do the filtering. In Claude Code's experimental Code Mode, Claude writes JavaScript that makes tool calls, and a tool named `REPL` runs that code. Ben writes a `PostToolUse` hook that matches `REPL`, which lets him check or redact what the code returns. The same hook runs when background code finishes and when code throws an error, so one hook handles those cases too.

One gap remains. The hook can't be relied on to hide a value in a refused tool call's input, such as a Bash command. The `refusedCalls` field can repeat that input, and Claude reads it unchanged.